The General section of a Claude project's **Project settings** includes these four settings. **Name and icon** sets how the project appears in the sidebar. **Coordinator** picks the model for Claude in the project conversation. **Threads** picks the model and effort level for new threads, the units of work Claude starts for each task. **Project instructions** holds the standing rules that every new thread receives. Projects are in public beta on Pro, Max, Ultra, Team, and Enterprise plans.